A freelancer building an in-chat grocery basket posts a chat message every time the shopper adds or removes something. The conversation fills with clutter, yet Claude still needs to know what is in the basket.

The widget-templates reference of the `build-mcp-app` skill, part of the mcp-server-dev plugin in anthropics/claude-plugins-official, splits this between two calls. Silent state, such as cart or selection changes, goes through `updateModelContext`, which informs Claude without spamming the chat. `sendMessage`, which posts a message in the user role, is reserved for terminal actions such as "checkout" or "done". The reference counts this among the carousel patterns that tested well. For the basket, each add or remove becomes an `updateModelContext` call, and only the final button sends a message:

```javascript
app.sendMessage({ role: "user", content: [{ type: "text", text: "checkout" }] });
```